Workloads on VMs or bare metal often carry SPIFFE IDs built from a hostname and a service, as in `spiffe://<trust-domain>/host/<hostname>/<service>`. Workloads registered through spire-controller-manager's `ClusterSPIFFEID` resource default to a namespace and service account, as in `spiffe://<trust-domain>/ns/<namespace>/sa/<service-account>`. Neither layout is mandatory, since operators define the path. When setting up Workload Identity Federation for the Claude API, find the scheme your registration entries actually use and mirror it in the federation rule's `subject_prefix`.